Assembly instructions for a furniture retailer's products mix written steps with diagrams. A developer building a customer assistant wants to bundle each step and its drawing into one citable item. Some steps in her data have a drawing and no words at all.

The Claude API's `search_result` block, used to give Claude attributable content, carries text and nothing else. Images and other media aren't supported in its `content` array. Every item there has to be a text block whose `type` is `"text"` and whose `text` is a non-empty string.

Her converter should therefore leave the drawings out of `content` and skip steps with blank text, or supply written descriptions for them:

```json
{
  "type": "search_result",
  "source": "kb://shelf-assembly",
  "title": "Shelf Assembly",
  "content": [
    {"type": "text", "text": "Step 1: Insert four dowels."},
    {"type": "text", "text": "Step 2: Attach the side panel."}
  ],
  "citations": {"enabled": true}
}
```